Review comments arrived on pull request 482 a week after Daniel, an open-source maintainer, had worked on it with Claude Code. He had held many other conversations since then and could not remember which one belonged to that change.

The Claude Code CLI can narrow the search by pull request number:

```bash
claude --from-pr 482
```

The general form is `claude --from-pr <number>`. It opens the session picker filtered to sessions linked to that pull request, where a session is a saved conversation tied to a project directory. The command shows a filtered picker, so Daniel still selects the session he wants from it. Plain `claude --resume` opens the same picker without the pull request filter.